Your Anthropic account team is the contact for requesting access to self-hosted Claude Managed Agents, the option in which you host the Managed Agents service and its sandboxes. If you belong to a Claude Console organization that already has access, sign in to the Claude Console at https://platform.claude.com and switch to that organization. You don't need to use the hosted service, which Anthropic runs, beforehand.